Claude Models on Google Cloud (Anthropic managed) can end a request once it has run for 30 minutes, and a request ended that way has no resumption token, the value that Resumable Messages (beta) uses to continue a turn. To let the turn pause before that point, send the `resumption-2026-10-08` beta header and give the top-level `server_timeout_minutes` field a value from 15 to 29. The relevant part of the request body looks like this:

```json
{
  "server_timeout_minutes": 25
}
```